For testing the Claude Agent SDK for Python, the anthropics/claude-agent-sdk-python repository keeps a simple agent as a fixture alongside its code. The purpose is written into the agent's own description field, which reads "A simple test agent for SDK testing". That agent is called `test-agent`, and the definition file that declares it sits at the path `.claude/agents/test-agent.md` within the repository.